**Q: Covered Models on Microsoft Foundry, subscription already on Legacy ZDR. Zero retention or 30 days?**

Thirty days, unless you qualify for zero. Covered Models are Claude models that require 30-day data retention except for customers who qualify to use them with zero data retention. Having legacy zero data retention (Legacy ZDR) on the Azure subscription doesn't answer that question, so ask your Anthropic account team whether you qualify.

If you're going ahead with 30-day retention on Foundry, use the steps in the support article "Data retention practices for Covered Models" at https://support.claude.com/en/articles/15425996-data-retention-practices-for-covered-models. The Claude Console steps aren't the ones to follow for Foundry.